**Worked Example: Reading the Sample Inclusion List in Section 5.1**

Section 5.1 of the NIH/FDA protocol template bundled with the clinical-trial-protocol skill (Anthropic's anthropics/healthcare repository) defines inclusion criteria as characteristics that define the population under study, which every potential participant must satisfy. A protocol should first state that all of them must be met and then list each one. The customizable example opens accordingly: "In order to be eligible to participate in this study, an individual must meet all of the following criteria:"

The template suggests categories to consider, and its nine sample items illustrate most of them. Angle brackets mark details the writer supplies.

| Suggested category | Sample item |
|---|---|
| Consent and assent | 1. Signed and dated informed consent form |
| Willingness and ability to participate | 2. Stated willingness to comply with all procedures, and availability for the study's duration; 6. ability to take oral medication and adhere to the regimen |
| Age range | 3. Male or female, aged `<specify range>` |
| Health status, diagnosis or symptoms | 4. Good general health, or diagnosed with `<specify condition/disease>`, or exhibiting specified signs, symptoms or findings |
| Laboratory ranges | 5. `<Specify laboratory test>` results between `<specify range>` |
| Appropriate contraception | 7 and 8 |

Item 7 covers females of reproductive potential: highly effective contraception for at least 1 month before screening, during participation, and for `<specify duration>` weeks after administration of the intervention ends. Item 8 covers males of reproductive potential: condoms or other methods to ensure effective contraception with a partner. Item 9 is agreement to follow the Lifestyle Considerations in section 5.3 throughout the study.

Background medical treatment is another suggested category, and further criteria should be added as the design and risk warrant.